Ten to fifteen minutes is the time a new user is told to expect for explaining what kind of AI governance shop they run. That learning step comes ahead of the help being promised, which covers triaging AI use cases, assessing AI impact, reviewing AI vendors and watching for regulatory changes. The estimate and the list of jobs both appear in the opening words of the setup interview, which is run by the `cold-start-interview` skill of ai-governance-legal, a plugin published in Anthropic's claude-for-legal repository on GitHub.